Giving every employee access to large language models without handing out and managing API keys was possible at Block because its connection to Databricks uses OAuth with short-lived credentials, according to Principal Data and Machine Learning Engineer Bradley Axen. "We care deeply about secure data integrations," Axen said. This setup, which also allows new models to be switched on for everybody at once, weighed heavily in Block's choice of Claude on the Databricks Data Intelligence Platform, as Anthropic's case study recounts.